**Environment key**

An environment key authenticates a self-hosted worker to its queue in Claude Managed Agents (beta) on the Claude API. Only the Claude Console can generate one: open the environment and click **Generate environment key**. That restriction holds even for environments created through the API. Export the key and the environment ID on the worker host, where the `ant` worker reads both variables:

```bash
export ANTHROPIC_ENVIRONMENT_KEY="sk-ant-oat01-..."
export ANTHROPIC_ENVIRONMENT_ID="env_..."
```